# Runbook: operating the bucket behind Enterprise Frontier Safeguards on Google Cloud

**Scope.** This runbook is for operators whose organization uses Enterprise Frontier Safeguards (EFS) on Google Cloud.

**Background.** EFS launched in beta on November 23, 2026, on Claude Platform, Claude Platform on AWS, and Claude Models on Google Cloud (Anthropic managed). It provides Zero Data Retention (ZDR) to eligible organizations that use Claude's most capable models. Anthropic does not keep the prompts and responses. Encrypted copies, known as Sealed Safety Data, are written to a bucket in the organization's own cloud account.

**1. Confirm where the workspace stores data.** If a workspace uses Anthropic-managed storage, it is not on EFS, since Anthropic holds that workspace's Sealed Safety Data.

**2. Set the bucket and key.** The data controls API, added in beta on November 24, 2026, sets the Cloud Storage buckets and Cloud KMS keys that EFS uses for a project on Google Cloud's Agent Platform. Anthropic must approve the setting of a key or bucket, so plan the change around that approval.

**3. Watch bucket health.** Anthropic checks buckets used as customer-owned storage once a day. Organization webhooks, which are in beta, gained two matching event types on November 23, 2026:

| Event type | Sent when | Suggested handling |
|---|---|---|
| `external_storage.failed` | The bucket fails the daily check | Open a ticket and inspect the bucket |
| `external_storage.recovered` | The bucket passes again | Close the ticket |

Because the check is daily, these events report the result of that check and are not a minute-by-minute status signal.